**Q: `UserPromptExpansion` matcher in Claude Code: what does it match against? And how do I catch everything?**

The matcher, the filter that decides whether a hook runs for an event, is compared with `command_name`, the name of the command the user typed. A matcher of `deploy` therefore picks out `/deploy`. A plugin's skill carries its plugin prefix in that field, as in `my-plugin:example-skill`.

To catch everything, leave the matcher empty. The `UserPromptExpansion` hook then fires on every prompt-type command, which is handy if you want to log which commands users invoke instead of targeting a single one.